The OAuth troubleshooting guidance in the plugin-dev toolkit's mcp-integration authentication reference addresses scope issues and token expiration for Model Context Protocol (MCP) servers in Claude Code. For scope issues, it says a user may need to re-authorize to obtain new scopes and that the server's documentation should be checked for the required ones. For expiration, Claude Code refreshes the token automatically, and if the refresh fails it prompts re-authentication.